Stylists who rent chairs through a salon booth-rental app want a readable recap of their sublease. The app's developer has the prompt written but ends up saving a whole response object to the database instead of a string.

With the Claude API's Python SDK, the request goes through `client.messages.create`, and the reply's `content` holds blocks, each with a `type`. Anthropic's legal summarization example takes the first block whose type is `"text"`. Its defaults are Claude Opus 5.6 (`claude-opus-5-6`) and a `max_tokens` of 16000. The analyst role goes in `system`, and the prompt is the single user message.

```python
client = anthropic.Anthropic()

response = client.messages.create(
    model="claude-opus-5-6",
    max_tokens=16000,
    system="You are a legal analyst specializing in real estate law, known for highly accurate and detailed summaries of sublease agreements.",
    messages=[{"role": "user", "content": prompt}],
)

summary = next(block.text for block in response.content if block.type == "text")
```

The `summary` string is the value to store.